An organization that reaches Claude through its cloud platform can see AWS or Google Cloud principals credited with usage in the beta Usage and Cost Analytics API. These federated cloud identities are one kind of requester; users and service accounts are two more, and the API key stands in when none of the three is behind a request. To see them, group by `actor` and read the object's `type`. Code should also handle `actor: null`, which marks usage tied to no identity.